`GET /healthz` and `GET /readyz` are the endpoints for monitoring each replica of a Claude apps gateway. Use `/healthz` as the liveness probe and `/readyz` as the readiness probe.

```text
liveness:  GET /healthz
readiness: GET /readyz
```

`/readyz` verifies that the gateway's store is reachable. One setting changes its timing: with a readiness grace period set, `/readyz` goes on reporting ready for up to that length of time after the store stops answering.